**Q: If my Claude Code mod renders a `Link` with a really long URL, it just gets trimmed, right?**

No. A `Link`'s `href` is limited to 2,048 characters, and if it's longer, the `ui.render` hook that returned it fails. That hook is the one that returns your mod's tree of elements, so check the length of any URL you build dynamically.

Several other props behave the same way, with a limit of 10,000 characters:

- a `Code`'s `language` or `path`
- a `Select` option's `value`
- a `Client`'s `module`

If any one of these is longer than 10,000 characters, the `ui.render` hook that returned it fails too. For a `Select`, keep each option's `value` short instead of packing bulky data into it.